**Q: Commerce Layer Metrics MCP server: that's orders only, right?**

No, it reaches further than orders. The Commerce Layer Metrics Local MCP Server, offered as a plugin in the Claude marketplace, exposes a set of tools for interacting with the Commerce Layer Metrics API, which is documented at https://docs.commercelayer.io/metrics. According to its marketplace listing, the server lets you extract "almost any kind of data information" from three kinds of history in your organization: orders, returns and carts. The tool list reflects that scope. Next to `orders-stats` you will find `returns-stats` and `carts-stats`, and the same goes for the search and breakdown tools. Note that the listing's claim is "almost any" kind of data, not every kind.